**How do I revoke Bundle access that the API doesn't even list?**

*For example, our Claude Tag Bundle has write access to a repo on someone's personal GitHub account.*

Change it in claude.ai. Access missing from a Bundle's repository lists stays in the Bundle even after Update Bundle Repositories clears both lists. That covers personal accounts' repositories, GitHub Enterprise hosts that use a port other than 443 or are set up twice, disconnected GitHub organizations, and repositories that the GitHub App stopped reaching.

One exception exists. Adding an `owner/*` entry, such as `acme/*`, drops access to the repositories in that GitHub organization that the GitHub App stopped reaching. The Claude Tag API is a beta offered to Claude Enterprise organizations only.